Cold, dead, old or ghosted leads are GoHighLevel leads who have stopped answering. To bring them back, MakeBox's Lead Follow-Up for GoHighLevel plugin can locate them and draft a single short message for each one, which goes out only once it has been approved. The skill that does this work is named `revive-quiet-leads`.